A contractor leaves a golf course management company, and a copy of the credential that the on-site connector uses to sign in may have left too. The developer wants to know whether irrigation commands sent by Claude are now readable.

In a Claude Enterprise MCP tunnel, that credential is the connect token. Someone holding only that token can divert requests to their own tunnel client, and those requests can fail. The contents stay unreadable to them, because the TLS session encrypts each request from Anthropic to your proxy.

A setup token changes the outcome. With both tokens, the attacker can add their own certificate authority (CA), run a proxy that Anthropic trusts, and read requests. Revoke the setup token after setup, whether the install runs on Helm or Docker Compose. If only the connect token could be exposed, follow the tunnel's leak response.